A cheese dairy's Go backend has a claimed job in hand for its batch-labelling agent. Two questions remain for the developer: which fields to pass along, and whether to do the work while the incoming request is still open.

The call is `worker.HandleItem` in the Go SDK, which services one already-claimed work item for a Claude Managed Agents self-hosted sandbox, where tools run on your infrastructure. It takes five options:

```go
worker.HandleItem(ctx, environments.HandleItemOptions{
	WorkID:         item.ID,
	EnvironmentID:  item.EnvironmentID,
	SessionID:      item.Data.ID,
	EnvironmentKey: environmentKey,
	WorkSecret:     item.Secret,
})
```

`item` is the work item claimed by the poller from `environments.NewWorkPoller`, and four of the five values come from it. `WorkSecret` must always be set, or sessions with memory stores fail at claim time.

As for timing, a session run outlives the webhook delivery timeout. Acknowledge the delivery, make these calls in a goroutine off `context.Background()`, and keep the process alive until it finishes.